**The data controls API and customer-held EFS keys and buckets**

The data controls API, which is in beta, lets a platform set an encryption key and bucket on an end customer's user profile. It serves the case where an Enterprise Frontier Safeguards (EFS) end customer on Claude Models on Google Cloud (Google managed) holds their own key and bucket. The platform asks its account team for the full steps before starting. Safety Cases for that customer, which appear when automated review finds possible misuse, go to the customer's bucket.